A successful response doesn't prove that a request behaves the same after moving from Claude Opus 5.5 to Claude Fable 5.2. If the bill, the response time or the output quality changes while nothing fails, check whether the request sets a thinking depth at all. Left unset, it was `medium` on Claude Opus 5.5 and becomes `high` on Claude Fable 5.2. The setting responsible is `effort`. Give it an explicit value in each migrated request, then compare effort levels again on your own evals.